**An employee left today. Can I drop them from our Claude Console organization with my Admin API key, like I used to?**

Not with default settings. Removing a member is a sensitive action, meaning an Admin API request that changes who has access, and by default it needs an access token with the `org:admin` scope. All three organization-level membership changes are covered:

```
POST   /v1/organizations/invites            (invite someone)
POST   /v1/organizations/users/{user_id}    (change a member's role)
DELETE /v1/organizations/users/{user_id}    (remove a member)
```

The host is `https://api.anthropic.com`. If an API key still works for you, check whether **Allow API keys to perform sensitive actions** is on; Anthropic enabled it in some organizations to keep existing scripts working. When the person involved is an admin, only some credentials can make the change.